**`task_budget`: what it measures**

`task_budget` is a field of `output_config` in the Claude API that sets an advisory token allowance for one agentic turn, meaning everything Claude does in response to a user message with no tool results. It counts what the model sees: thinking, tool calls, tool results and text. The size of the request payload that your client sends is not the quantity being measured. On supported models such as `claude-opus-5-6`, the feature is in beta and needs the `task-budgets-2026-03-13` beta header.